**Twelve Klaviyo skills in one Claude plugin**

Someone who wants Claude to help with Klaviyo work can add 12 skills through a single plugin. By the listing's description, they range over audiences, consent, signup forms, ecommerce flows, email and SMS, campaign testing, deliverability, reporting, and API planning of the read-only kind. The bundle appears in the Claude plugin marketplace at claude.com/marketplace/plugins, with an "Add to Claude" option, under the name Klaviyo Skills – Automations.app.